A crossword-clue generator written in Python runs fine on its author's laptop, but the test pipeline, which starts with an almost empty environment, reports that it cannot work out where to send requests. The tool calls Claude through Claude Platform on AWS with the beta `AnthropicAWS` client, and that client has no default region. It uses the region for two jobs: signing requests with AWS Signature Version 4 (SigV4) and building the base URL. When it needs a region and finds none, it fails with an error.

The fix is to pass `aws_region` when creating the client or to export the variable in the pipeline:

```bash
export AWS_REGION='us-west-2'
```

One setup works without any region: authenticating with an API key while a base URL is set in the `ANTHROPIC_AWS_BASE_URL` environment variable. A pipeline that signs with SigV4 still needs a region.